**Claude in Chrome for checking published assets**

Claude in Chrome can open live pages and run the same brand checks on what renders there that an audit in Claude Cowork ran on the exported files. Exports are one step removed from what customers see, so this catches cases where the file was fixed but the page still shows the old version. A follow-up prompt can supply the pages through a CSV file:

```
For each high-confidence violation, open the live page listed in asset-urls.csv in Chrome and tell me whether the published version has the same issue or has already been corrected.
```